**Exclusive routing to a custom OpenTelemetry endpoint**

A custom OpenTelemetry endpoint for Office agents, Claude's add-in for Microsoft Office, is the exclusive destination for telemetry once it is configured. Spans, the records that make up each user turn's trace, go to the organization's collector and aren't dual-sent to Anthropic. The rule holds for both groups that can set up a custom collector: Claude Enterprise organizations and direct-provider deployments that use Amazon Bedrock, Google Vertex AI, or a gateway.